A commercial cleaning contractor has just approved his February books and asks how much cash to expect over the next three months, given that clients pay late. Step 2 of the close-month skill in Anthropic's small-business plugin answers this by running the cash-flow-snapshot skill with the reconciled month as its historical base. Its inputs are the closed-month figures from Step 1: actual AR (accounts receivable) collection timing, actual fixed costs as coded, and actual settlement lag. Its output is a 30/60/90-day forecast with confidence bands and named risks. The step begins only after the owner signs off on the close, but it has no approval gate of its own, because the forecast is read-only.